A capture of exactly 2576x1456 pixels divides into 92 by 52 units of 28 pixels, and 92 × 52 is 4,784. Adding one pixel row rounds the height up to 53 units, giving 4,876, which is too many. The count follows `⌈width / 28⌉ × ⌈height / 28⌉`, and that rounding is why a pixel total (approximately 3.75 megapixels) is the wrong target for resizing. The 4,784 visual-token cap and a 2,576-pixel long edge define the Claude API's high-resolution tier, used by Claude Opus 4.7 and later, including every model that supports `computer_toolset_20260801`.